An amateur observatory network stores, for every background helper sorting sky images, a database row whose primary key is the helper's agent ID. Inserts started failing for some helpers because no ID was present.

Those helpers are inline agents. In Claude Managed Agents (beta), a dynamic workflow run can use agents that the workflow defines itself, and their threads show `agent.type` as `"inline"`. Such an `agent` object has no `id`, `version` or `multiagent`. It does show the `name`, `description` and `system` the workflow gave it, and its other fields are what that agent runs with.

```python
# Python; thread is parsed JSON
agent = thread["agent"]
if agent.get("type") == "inline":
    row = (None, agent["name"], agent["system"])
else:
    row = (agent["id"], agent["name"], agent["system"])
```

The table needs an agent ID column that can be empty, and a different key.